**Drill debrief: stopping an Argo CD install of a Claude Enterprise MCP tunnel**

This practice drill assumed that an attacker had the tunnel's connect token and a certificate's private key from the tunnel stack. That pair lets an intruder run a proxy that Anthropic trusts and read the organization's requests, so the team rehearsed the compromise response, which shuts the tunnel down and replaces it.

**Finding 1: the stack was stopped too early.** The engineer deleted resources before the Owner archived the tunnel. In a real incident, an attacker's tunnel client could then be the only one connected. The stop commands, which cut open calls, belong immediately after archiving and never before it.

**Finding 2: automated sync was left on.** With Argo CD, it must be turned off before the commands run.

**Finding 3: the script included `helm uninstall mcp-tunnel -n mcp-tunnel`.** A plain Helm install runs that line between the pod deletion and the pod listing. Argo CD and `kubectl apply` installs omit it. The corrected Argo CD sequence is:

```bash
kubectl delete deployment,replicaset -n mcp-tunnel -l app.kubernetes.io/instance=mcp-tunnel --cascade=orphan
kubectl delete pod -n mcp-tunnel --grace-period=1 \
  -l app.kubernetes.io/instance=mcp-tunnel,app.kubernetes.io/component=gateway
kubectl -n mcp-tunnel get pods
```

**Finding 4: nobody read the final output.** If the listing shows a tunnel pod, the commands must be run again. There are only two exceptions. With Argo CD, finished pods of the `mcp-tunnel-cert-renew` CronJob can stay. The `mcp-tunnel-setup` pods of a failed setup Job can stay until the stored credentials are deleted.